`response.parsed_output` gets its TypeScript type from the way the schema was declared for `jsonSchemaOutputFormat()`, the Claude TypeScript SDK helper that passes a plain JSON schema to structured outputs. A schema marked `as const` produces an inferred type with no extra work. One that is imported or generated produces `unknown`.

```typescript
const format = jsonSchemaOutputFormat({
  type: "object",
  properties: {
    name: { type: "string" },
    demo_requested: { type: "boolean" }
  },
  required: ["name", "demo_requested"],
  additionalProperties: false
} as const);
// parsed_output: { name: string; demo_requested: boolean } | null
```